A game studio has several helper agents translating quest dialogue at once. The German one is working from an outdated script, and the developer wants to halt it while the French and Japanese ones continue.

In a Claude Managed Agents (beta) multiagent session, every agent runs in a separate thread, its own event stream and conversation history. A `user.interrupt` event can be aimed at a single thread by including that thread's `session_thread_id`. In Python:

```python
# german_thread_id holds the ID of the thread to stop
client.beta.sessions.events.send(
    session.id,
    events=[{
        "type": "user.interrupt",
        "session_thread_id": german_thread_id,
    }],
)
```

Leaving the field out would change the scope entirely, because the interrupt would then hit all non-archived threads, the primary among them. Threads that belong to a dynamic workflow run are covered by separate interrupt rules.